**5XX server errors from the Zoom REST API**

`500 Internal Server Error`, `502 Bad Gateway` and `503 Service Unavailable` are the server errors covered by the common-errors reference in the Zoom plugin, a partner-built plugin in Anthropic's knowledge-work-plugins repository. A 500 is described as a Zoom server error and is retried with exponential backoff. A 502 is a gateway error and is retried after a delay. A 503 means the Zoom service is down, so the reference advises checking status.zoom.us and retrying later.